Before a demo, a support technician wants a quick look at which files are stored on her handheld, and writing a whole app for one check seems like too much work.

The cardputer-buddy skill in the cwc-makers plugin includes a tool for this among the Cardputer Buddy dev loop scripts in `buddy/scripts/` of the local `build-with-claude` clone. `repl_run.py` executes a one-shot REPL command on an M5Stack Cardputer-Adv, meaning a single snippet of MicroPython passed through the `--script` option. The skill's example prints the contents of `/flash`, which answers her question:

```bash
python3 buddy/scripts/repl_run.py --port <PORT> --script "import os; print(os.listdir('/flash'))"
```

She fills in `<PORT>` with the port that `detect.py` last reported, such as `COM3`. Asking Claude to "run on the device" is one of the skill's listed triggers.